A confirmation check for consequential actions, in an application built on the Claude API's computer use toolset (`computer_toolset_20260801`), asks a human before something with real-world effect happens, such as completing a financial transaction. Its place is before each individual `tool_use` block runs. One response can be a batch action, meaning several calls returned together, and a batch can carry a multistep action through to completion within one turn.